One login system serves the separate Claude connectors of a campsite-reservation company, covering tents, cabins and canoe rentals. Its developer would prefer a single request to Anthropic over three.

One request is enough for sign-up from your connector, the Signing in with Claude beta feature that offers **Continue with Claude** to people adding a connector. In the Claude Console, she first switches to the organization's default workspace, because a request from any other workspace fails. On the OAuth app's **Settings** tab, **Submit for review** under **Connectors** opens the **Submit connectors for review** dialog box. It takes up to 10 connectors whose servers use that app's client ID, and a second click on **Submit for review** sends them.

The Console might also let her submit connectors along with the app's own review. Some changes and data settings block or cancel a request.